**Questions and answers on the numbers in a `tres-tx-story` diagram**

The `tres-tx-story` skill, part of the TRES Finance plugin for Claude Code, fixes the arithmetic of the SVG flow diagram that it draws for a blockchain transaction.

*How are token amounts written on arrows?*
There are four bands. A million or more is shown with one decimal in the style of "1.2M". A thousand or more is shown like "264K" or as a comma-separated integer like "12,233". An amount of 1 or more is rounded to no more than 2 decimal places, and an amount below 1 keeps up to 4 significant figures, as in "0.033".

*Does the gas arrow count toward the layout?*
It is left out of `N`, which counts only outflow and inflow arrows. The gas arrow hangs 60px below the bottom of the left wallet circle.

*Where is the vertical centre of the nodes?*
It is at 50 + (N × 34) / 2, because every arrow row uses 34px. Three non-gas arrows put it at 101.

*How tall is the SVG?*
The height is node_centre_y + node_radius + 80, with a floor of 230px. For three arrows and the wallet radius of 46 the sum is 227, so the floor applies.

*Where do the arrows go?*
They are spaced 34px apart around the node centre, and the first is at node_centre_y − ((N−1) × 34) / 2, which is 67 for three arrows. Wallet-to-contract outflows use the left half, and contract-to-wallet inflows use the right half. A lone inflow that accompanies multiple outflows is centred at node_centre_y.